A freelance developer, Olek, is building an integration for a conference organizer. Looking up the permission needed to fetch one event, he finds two nearly identical strings in the same table cell and wonders whether one is a typo.

Neither is. The Zoom plugin for Claude, in anthropics/knowledge-work-plugins, carries a reference file, `skills/oauth/references/granular-scopes.md`, that matches Zoom API endpoints to granular OAuth scopes, the permission strings tied to those endpoints. For the Zoom Events groups Attendee Actions, Co Editors, Emails, Event Access, Events and Exhibitors, every scope appears in two forms: a base scope and a variant ending in `:admin`. The endpoint Get an event shows the pattern:

```
zoom_events:read:event
zoom_events:read:event:admin
```

The same pairing holds across those six groups, as with `zoom_events:write:exhibitor` and `zoom_events:write:exhibitor:admin` for creating an exhibitor.